Anthropic's Admin API administers an organization and never sends messages. Its endpoints live under `https://api.anthropic.com/v1/organizations/*` and handle members and roles, invites, workspaces and workspace members, and API keys. They also cover rate limit reports, usage and cost reports, service accounts, workload identity federation (WIF) and customer-managed encryption keys (CMEK). User profiles for end customers are not part of it; a separate API handles them.